**I work in grantmaking and I'm curious why Brian Impact Foundation thought a language model suited philanthropy at all. What was their reasoning?**

The reasoning came down to the kind of data involved. Soomin Syd Kim, project director at Brian Impact Foundation, put it this way in Anthropic's customer case study: "Most of the data we use in the philanthropy sector is unstructured, so it is perfect for GenAI and large language models." GenAI here means generative AI. She also noted that the problem is not unique to her sector, since investors performing due diligence face a similar one. Her team went on to build BEES (Benevolence Enhancing Expert System), a platform that uses Claude to summarize data about potential fellows.